Appending a system message is one of two ways to give Claude Fable 5.2 new instructions after a conversation has started. It relies on mid-conversation system messages, so it works only where those are available. The other way is to write the new instructions into the newest turn. Both approaches leave `system`, `tools`, and earlier messages untouched, which matters because changing them can fail the prefix check, and Claude Fable 5.2 returns a 400 error for a request that fails it.